A marketing lead named Tomás has Google Drive linked to his own claude.ai account, and he hears that the company's Slack assistant has Google Drive too. He wonders whether these are the same link under two names.

They are two different things in Claude Tag, the Claude that works in Slack on Team and Enterprise plans. What Tomás has is a connector: a tool on his own claude.ai account, private to him and used in his one-to-one direct messages with Claude Tag.

What the team shares is a connection: a tool connected on the Claude Tag admin page. A connection is Claude Tag's own sign-in, shared by the workspace or by a channel, and it records every action under Claude Tag's name for audit and revocation. In short, a connection belongs to Claude Tag and a connector belongs to the user.